**Q: We don't have access to the system yet. Can a custom connector in Claude for Manufacturing still be registered so it's ready to go?**

Not yet. The custom-connector skill registers a connector at Step 11, and only after Step 10 has passed on real records. Where Step 10 cannot run, because there is no instance yet, access has not been granted, or the run is a test, the connector's status is "Untested: not registered". That status is stated in the reply and on the credential record. When registration does happen, it states concretely what the connector reaches, what it cannot do, how it refreshes, and which skills it now unblocks.